**Q: Can I choose which model steps in when a safety classifier declines a request in self-hosted Claude Managed Agents? And will I be notified when it happens?**

No on both counts. Model fallback exists only with the `anthropic` provider, and Anthropic chooses the fallback model, which might be less capable than the one your agent names. No event reports the swap. You can spot it by retrieving the session: if a fallback model wrote the latest reply, the session shows that model's ID in place of the agent's own.

What you can do is turn fallback off. Set `inference.model_fallback` to `false` and apply the change, and only the models that your agents name are allowed. A declined request then ends the turn with a refusal. Only `anthropic` accepts this setting, so remove it before switching providers.